**The Claude Academy macroeconomics syllabus example**

Claude Academy's syllabus example shows Claude mapping an Intro to Macroeconomics course. Claude arranges the weeks by tier and draws arrows between topics such as Supply & demand, GDP & national income, Unemployment, Aggregate demand, Aggregate supply and AD-AS equilibrium. Every week receives one of three tags: locked, moderate, or flexible. Color adds a further cue, with locked weeks in one color and movable weeks in another.